**Q: My understanding is that the Supabase connector for Claude is read-only, so it can look at my data but not change anything. Correct?**

That's mistaken. The Supabase connector in the Claude marketplace is described as doing work that changes a project. Its listing says Claude can execute SQL queries on PostgreSQL databases, design and modify table schemas, deploy serverless edge functions, and configure user authentication. Modifying a schema alters the structure of your tables, deploying an edge function ships code, and configuring authentication changes how users sign in. SQL runs through the connector's `execute_sql` tool.